A developer building a warehouse inventory assistant learns that his company reaches Claude through Claude Platform on AWS. He has used the Claude API before, so he heads for the API keys page in the Claude Console to make a key, as he did on earlier projects.

For this project that is the wrong console. Claude Platform on AWS uses its own keys, and you create them in the AWS Console. The Developer API keys he remembers (personal, service account and legacy workspace keys) are the ones created in the Claude Console.

He should create the inventory assistant's key in the AWS Console instead. How to send that key with a request is covered under "API key authentication" on the Claude Platform on AWS page.